A solar installer's developer connects Claude to a CRM with a signing key read from disk. By mistake he points at a large export file, and the call returns `400` with no error code.

The Claude Tag API (beta, Claude Enterprise organizations only) limits key material in a Bundle credential to 65,536 bytes. This holds for `key` in a `gcp_service_account_key` credential and for `private_key` in an `oauth2_jwt_bearer` credential, which must be an unencrypted RSA private key in PEM format. With the Python SDK and the right file:

```python
from pathlib import Path
import anthropic

client = anthropic.Anthropic()

credential = client.beta.organization.claude_tag.bundles.credentials.create(
    "capp_011CZkZjLP1cWxj5EtMmdgbq",
    display_name="Customer records",
    allowed_hosts=["crm.example.com"],
    auth={
        "type": "oauth2_jwt_bearer",
        "private_key": Path("private-key.pem").read_text(),
        "token_endpoint": "https://login.example.com/oauth2/token",
        "issuer": "crm-client",
        "audience": "https://login.example.com",
    },
)
```

A size check on `private-key.pem` before the call catches this mistake early.